**Providers that send conversations to Anthropic**

The Claude API, Claude Platform on AWS, and Claude Models on Google Cloud (Anthropic managed) are three providers on which Claude Desktop on third-party (3P) conversations are sent to Anthropic. Two of these names mention a cloud vendor, but they shouldn't be confused with Amazon Bedrock or Google Cloud's Agent Platform, where the cloud provider governs data handling at the inference endpoint.